**Using more than one MCP authorization extension at once**

An MCP implementation that needs two or more of the extra authorization mechanisms offered as extensions to the Model Context Protocol does not have to pick just one. It can take on several at the same time, because each extension is built as a module and is meant to operate alongside the others without conflicting. The 2026-07-28 authorization specification describes MCP authorization extensions as composable for this reason.